To get a JWT (a signed identity token) that it forwards to Anthropic, the Claude Platform on AWS gateway calls AWS STS as the principal making the request. Each caller, using SigV4 or an API key, therefore needs permission for both `sts:GetWebIdentityToken` and `sts:TagGetWebIdentityToken`. When one is missing, the response is a 403 `permission_error` whose message identifies the denied action. Custom policies must add the pair explicitly. A principal with administrator access already has them, and so does one that holds any of three AWS managed policies: `AnthropicReadOnlyAccess`, `AnthropicLimitedAccess`, or `AnthropicFullAccess`.